A marketing analyst built a Claude skill for campaign briefs and offered it for the whole company to use. Weeks later colleagues still cannot find it, and she asks the platform administrator what became of it.

The administrator can trace it through Anthropic's Compliance API, whose `GET /v1/compliance/activities` feed logs submissions to the organization library. `org_library_submission_created` means a member submitted one of their own skills or plugins for publication. `org_library_submission_resolved` means a submission was accepted or denied, or that an accepted one finished publishing, so the type name alone does not prove approval. `org_library_submission_withdrawn` means a pending submission was withdrawn before any reviewer decided on it.

```http
GET /v1/compliance/activities?activity_types[]=org_library_submission_created&activity_types[]=org_library_submission_resolved&activity_types[]=org_library_submission_withdrawn
```

Each type returns additional fields of its own in the response `data`.